**Is any worker actually polling?**

*Sessions in my Claude Managed Agents self-hosted environment seem slow to start. Is there a quick check from Python or the terminal?*

Ask for the work queue's stats. In the Python SDK:

```python
import anthropic

client = anthropic.Anthropic()
environment_id = "env_..."
stats = client.beta.environments.work.stats(environment_id)
print(stats)
```

The CLI equivalent is `ant beta:environments:work stats`, and over REST it is `GET /v1/environments/{id}/work/stats` with the `managed-agents-2026-04-01` beta header. All three return `{type:"work_queue_stats", depth, pending, oldest_queued_at, workers_polling}`, so `workers_polling` is the field to read first.

This is a control-plane call that authenticates with `x-api-key`, not the environment key. Run it somewhere other than the worker host, because an organization-scoped key placed there is exposed to agent tool calls.